**Bulk jobs and slow tools don't mix in a batch**

A market research firm has an agent that starts long web crawls and gets the findings later in the conversation. To process many reports overnight, the developer packs the same Claude Messages API requests into a batch. Those requests come back as failures, and her check for 400 errors never fired.

Batch processing on Claude Platform doesn't support async tools. Inside a batch, a request that has the wait tool, or a `tool_result` block with the `status` field, ends with an `errored` result instead of a 400 error. The failure therefore appears in that request's batch result.

The fix is to send such requests outside a batch. Before queuing work, her code can look for the wait tool in `tools` and for `status` on any `tool_result` block, then route matching requests to the Messages API directly.